Detach a Claude Tag Bundle from a Slack channel, attach it to that channel again, and the identifier of the attachment comes back unchanged, because the same Bundle and target always yield the same one. A different pairing never shares it. This identifier is the Bundle Target's `id` in the beta Claude Tag API, part of the Claude API. It carries the prefix `btgt_` and is an opaque value.